During a design review at a property management company, a tech lead notices that her team has planned every feature of their Model Context Protocol (MCP) server as a function for Claude to call. That includes the tenant list for a dropdown and a canned move-out checklist. She wants a simple test for whether that plan is right.

The test is to ask whom each feature serves. The three MCP server primitives each serve a different part of the application stack: tools serve the model, resources serve the app, and prompts serve the users.

The tenant list feeds the app's UI, so it fits a resource. The move-out checklist is a workflow that staff start themselves, so it fits a prompt. Features that give Claude a capability to use autonomously stay as tools.